**`pattern=tool_schema_changed`**

`tool_schema_changed` is the pattern that the Claude API attaches to a `prefix_binding_mismatch` finding when a tool's definition changes mid-conversation. `prefix_binding_mismatch` comes from the preserved-thinking prefix check, which verifies that content before a replayed `thinking` block is unchanged on models that run it, such as Claude Fable 5.1. Despite the word "schema", the pattern is broader than edits to `input_schema`. A changed description gets the same label, so the pattern alone does not tell which of the two was edited.